Folders added in Settings > This Mac in Claude Duet for Mac can be searched and read by Claude, even while the Mac is locked. Claude is designed to ask first unless "Always allow" is on. Adding a folder doesn't let Claude change the files in it. Files that Claude uses are processed on Anthropic's servers, and what it finds stays with the conversation even if the folder is removed. On Team and Enterprise plans, the organization's computer use setting also covers folders.